Once an `add` tool has computed `"5"` locally, Claude still has to be told the answer. A manual loop in the Anthropic Go SDK does this in two steps. It first builds a `tool_result` block from the tool call's ID, the output and an error flag, using `anthropic.NewToolResultBlock`. It then wraps that block, together with any others from the same response, as a user turn with `anthropic.NewUserMessage`.

```go
res := anthropic.NewToolResultBlock(block.ID, "5", false)
messages = append(messages, anthropic.NewUserMessage(res))
```